The VeriActa plugin for Claude, which provides official EU and national law with cited provisions, includes two parts according to its Claude marketplace listing. The first, named Veriacta with a capital V, is a connector that connects to veriacta.ai. The second, written in lowercase as veriacta, is a component for answering questions about the law of European countries and of the EU.